**Sending a version date when listing external keys**

The value `2026-10-21` appears as a version header in the sample curl calls that list an organization's external key configs through the Claude API. Including the header is a choice, since `GET /v1/organizations/external_keys` (List External Keys) treats it as optional. The header that carries this date string is named `anthropic-version`, and curl adds it with the `-H` flag.

```bash
curl https://api.anthropic.com/v1/organizations/external_keys \
    -H 'anthropic-version: 2026-10-21' \
    -H "Authorization: Bearer $ANTHROPIC_API_KEY"
```